Labeling each person's Claude for M365 spans with their own ID or team calls for a channel that knows who the user is, whereas the manifest suits values that everyone shares. Two channels fit. A bootstrap endpoint receives the user's Microsoft Entra token on every request once `entra_sso=1` is set, so its response can vary by user or team. An ID token claim works as well, provided the organization has its own Entra app registration. Either one delivers the label through `otlp_resource_attributes`, a key the add-in disregards for Claude account sign-ins.